Each time her team finishes a change to an add-on for its Claude organization, release engineer Aroha wants the build pipeline to publish the new release and print the release history. She also wonders whether the pipeline can edit or erase an earlier release.

Plugin versions in the Anthropic Python SDK handle the first two wishes through beta methods on /v1/organizations/plugins/{plugin_id}/versions. `client.beta.organization.plugins.versions.create(plugin_id, **params)` sends POST and returns a `BetaPluginVersion`. `versions.list(plugin_id, **params)` sends GET and returns `SyncPageCursor[BetaPluginVersion]`. Both start with the plugin's ID. The Python SDK offers no update or delete method for plugin versions, so Aroha has no SDK call for editing or erasing one. In her pipeline code, `client` is the SDK client and the dictionaries hold keyword parameters.

```python
new = client.beta.organization.plugins.versions.create(plugin_id, **create_params)
history = client.beta.organization.plugins.versions.list(plugin_id, **list_params)
```